**Do Anthropic's bucket checks for EFS put test files next to our retained data?**

The verify role can't. In an Enterprise Frontier Safeguards (EFS) customer-held S3 bucket, `anthropic-efs-${RoleDigest}-verify` serves "Test setup" and the later checks, and it writes, reads and deletes test objects and their versions only under `verify/` and `safeguards-data/verify/`. RoleDigest is the stack's 20-character naming value.

Its other S3 access is read-only. It reads the bucket configuration, and it may read the inventory report manifests, `manifest.json` and `manifest.checksum`, under `inventory/` and `safeguards-data/inventory/`. Anthropic wasn't using that manifest statement (`ReadInventoryManifests`) when the CloudFormation template was written; it is included so that a later use needs no stack update.